A bakery owner bought a used oven after the dealer said, without ever checking, that it had been fully rebuilt. It had not, and her lawyer needs to know what she must show. The claim-chart skill in Anthropic's litigation-legal plugin (GitHub repository anthropics/claude-for-legal) has a template for negligent misrepresentation, based on Restatement (Second) of Torts § 552. Its five baseline elements are a misrepresentation of material fact, no reasonable grounds for believing it true, intent to induce reliance (or a statement made in the course of business for the guidance of others), justifiable reliance, and damages proximately caused.

Two warnings apply. Some jurisdictions require a fiduciary or special relationship, and others do not. The economic loss rule may also bar recovery where the loss is purely economic. The list is a baseline, so the local pattern jury instruction or governing statute controls.